**Steps for putting a time limit on stored chats and projects**

The chief of staff at a manufacturing company has decided that Claude conversations and projects should be kept for six months and no longer. The company has the Claude Enterprise plan, and she needs to know how to apply the decision.

Custom data retention controls handle this. They are an Enterprise plan feature, and a Primary Owner or Owner role is required. The procedure has three steps:

1. Log in to the Owner Enterprise plan account.
2. Set the desired retention period, which must be at least 30 days.
3. Save the changes.

Each month counts as 30 days, so six months equals 180 days. The third step takes effect at once: any data outside the new period is deleted immediately upon saving, permanently and without the possibility of recovery.